On a whiteboard at a wedding-venue marketplace, someone has written "agent tidies listings weekly" and a question mark. The developer has a working agent and wants a checklist of what the request must contain before she writes any Python.

A scheduled deployment in Claude Managed Agents (beta, header `managed-agents-2026-04-01`) starts sessions automatically, and creating one takes four things: agent configuration, environment configuration, one or more initial events, and a `schedule`. An initial event is a `user.message` or a `user.define_outcome`, and it begins the work of each session. In the Python SDK the four become arguments, passed here next to a `name`:

```python
deployment = client.beta.deployments.create(
    name="Weekly listing tidy-up",
    agent=agent.id,
    environment_id=environment.id,
    initial_events=[
        {
            "type": "user.message",
            "content": [{"type": "text", "text": "Tidy the venue listings."}],
        },
    ],
    schedule={
        "type": "cron",
        "expression": "0 20 * * 5",
        "timezone": "America/New_York",
    },
)
```